**Can the replay logic for Claude message threads wait until v2? Our prototype's calls all succeed so far.**

Build it now. Those successes tell you less than they seem to: in the message threads beta of the Messages API, neither a create response nor a continue response reports whether the API stored that turn. The answer arrives one step later, on the next continue request, which may return a 404 with `thread_not_found`.

Recovering from that means replaying, that is, sending the full conversation with `system` and `tools` in a fresh create request. You can only do so if your application has kept every message. Treat your own record as the source of truth for the conversation and include the replay path from the first version.